**`--ax-screen-reader` mode and deleted text**

`--ax-screen-reader` is Claude Code's screen-reader mode, and version 2.1.218 added announcements of deleted text to it. The announcements cover word deletions and line deletions. Anthropic's changelog names five shortcuts that produce them: `Option+Delete`, `Ctrl+W`, `Cmd+Backspace`, `Ctrl+U` and `Ctrl+K`. When one of these removes text in this mode, the deleted text is announced.